**`client.getMediaStream()`**

`client.getMediaStream()` returns the stream object that a Zoom Video SDK for Web app uses to start video and audio. It works only after `await client.join(...)` has run. The Zoom plugin for Claude lists calling it before the join as a common mistake, and in that case the method returns `undefined`.

```javascript
// ✅ CORRECT: Get stream after joining
await client.join(...);
const stream = client.getMediaStream();  // Works!
```